**I assume MethodSeal is meant for machine learning work on one particular model, and that it calls out to some hosted service. Is that right?**

No on both counts, going by its listing in the Claude marketplace. MethodSeal is the plugin that lets you pre-register a methodology, hash-seal it, and block unlogged edits to the frozen files, and the listing describes its scope as "Any model, any field." It is not presented as tied to one model or one discipline. On how it is built, the listing says "Pure Python standard library, no network." By that description, the plugin is written using only Python's standard library and makes no use of the network.